Back from a month's leave, a mobile developer tries to start a Claude Code cloud session from her laptop and is turned away with:

```text
Claude login not accepted · Run /login, then try again
```

The server refused to create the cloud session and answered with a 401. It didn't accept the Claude login her machine sent, which usually happens because the login expired or was revoked. Her colleague once saw a version of this line that began with different words: when the server gives its own reason, that reason fills the first part of the line, and the wording above appears otherwise.

The recovery takes three steps in Claude Code. She runs `/login`, completes the sign-in, and starts the cloud session again.